A **Beta token** on the page of a Claude Enterprise MCP tunnel is an ambiguous sign, and so is the prompt "Use connect tokens for this tunnel". Either one appears for an install on a `3.0.0-alpha` release of the chart, and either one also appears for an install on release 3.0.0 or later that was upgraded from alpha. The first case takes the alpha-release upgrade and the second takes the regular upgrade to a new release, so the running release has to be known.